# CAISey Questions Belong to the Advisor

Claude for Financial Advisors is a plugin from Anthropic, published in the GitHub repository anthropics/claude-for-financial-advisors. One of its files, providers/cais/ask-caisey.md, governs a read of CAIS. In such a read Claude asks CAISey, the assistant of CAIS, about a client's alternative investments or about a fund, using the `ask_caisey` tool.

The file's rules, titled "Asking CAISey", have a limited scope. They settle how each question is worded, which thread it goes in, and what to do with the answers that only CAISey gives. The fields a read fills, the status it returns and the way it quotes what CAISey does not hold are left to the read's own instructions.

The starting point for these rules is where the questions end up. According to the file, each call opens or continues a thread in the CAISey history of the signed-in advisor, and nothing in that history marks a question as sent by Claude. Every question therefore has to read as the advisor would ask it. The wording rules say the same thing in practical form: ask plainly and politely, and never mention the plugin, a skill, a schema, Claude, or how the answer will be read. They also say never to ask for terms, disclaimers or disclosures.

Thread names are outside Claude's control. The file reports that CAISey chooses a name from a thread's first question and may change it when the thread is continued. If the first answer looked nothing up, the thread receives no name at all and appears in the advisor's history as "New Chat", the same as an empty chat. Two rules follow from this: an opening question always names its subject, and a thread is never found by its name.